A recycling firm's reconciliation job drops a plugin from its local records whenever a lookup says "not found". Pointed at a newly added organization for the first time, it marked every single plugin as gone.

The job read too much into the status. The Plugins API returns `404` for a resource that is not found, and also when the API is not enabled for the organization, in which case the endpoints read as nonexistent. A useful safeguard is to call `GET /v1/organizations/plugins` first and halt if that request, which names no plugin, also returns `404`.

A different signal marks the wrong kind of organization. The API serves Claude Enterprise organizations only, and one that is not Claude Enterprise receives `400` with `this endpoint is not supported for this organization type`.